# Browser or broker: choosing a sign-in flow for Claude Desktop on 3P

When Claude Desktop on third-party (3P) signs users in at your identity provider, the enum key `inferenceIdpAuthFlow` (since version 2.7032.0) decides how that sign-in runs. It accepts `browser` or `broker`.

**Choose `browser` if** your provider is not Microsoft Entra ID, or your users run Linux. This is the default flow, and it opens the system browser. Register `http://127.0.0.1:<port>/callback` as the redirect URI with your provider. For Entra, the URI to register has no port: `http://127.0.0.1/callback`.

**Choose `broker` if** you use Entra ID and sign-ins must satisfy Conditional Access device or token-protection policies. The OS Microsoft Entra broker is Web Account Manager on Windows and Company Portal on macOS, and the flow does not work on Linux. It has two prerequisites:

- In `inferenceIdpOidc`, the object that describes your OpenID Connect provider, `issuer` is `https://login.microsoftonline.com/{tenant-id}/v2.0`.
- The Entra ID application registration includes the required redirect URIs.

**Add `browserFallback` to `broker` if** you want sign-in to continue in the system browser when the OS broker is missing or reports a fault. This boolean lives inside `inferenceIdpOidc`. It needs the redirect URIs of both flows registered, and the object's `resource` attribute must stay unset.

Weigh two consequences before you turn the fallback on. After a fallback, the app stores any refresh token that the identity provider returns. A Conditional Access policy that checks the device can also refuse the browser sign-in, so the fallback may not get such a user signed in.